A family-office analyst tracks one household's accounts at a custodian, on a portfolio platform and on an alternatives platform. He expects to be asked which one to trust, the way he was asked about his two CRMs, and is puzzled when the question never comes.

That is how Step 4 of the estate-and-tax-brief skill works in Anthropic's Claude for Financial Advisors plugin. The skill calls Step 4 a defined route, not a question. It reads every custodian, portfolio and alts platform whose tools Claude found and cross-checks their account titling. Having several platforms is not a reason to pick one. When two of them contradict each other, that contradiction is Step 4's blocking conflict. The question about which system is the book of record applies to the skill's other reads, such as the CRM, when more than one system could serve them.